**Q: Why do I have to add Salesforce myself in Anthropic's small-business plugin?**

Salesforce's Headless 360 server has a per-org address and OAuth client, so the plugin reaches Salesforce as a custom connector that the owner adds, rather than through the plugin manifest (the `.mcp.json` file that declares the plugin's connectors). The extra step affects only how the connection is set up. According to the plugin's connector-neutrality file, `shared/connector-neutrality.md`, Salesforce is "a peer like the rest" once it has been added. It then stands in the CRM category on equal terms with HubSpot, Monday.com and Zoho CRM, and no skill may rank it above or below them.